To learn that a user has moved from one room to another during a Zoom meeting with breakout rooms, a Zoom App registers a listener with the Zoom Apps SDK. The call takes the form below, where `handler` is the function the app wants to run on each move. As the Zoom plugin's breakout room guide describes it, the event fired on such a move is `onBreakoutRoomChange`.

```javascript
zoomSdk.addEventListener('onBreakoutRoomChange', handler);
```